A backend developer plans long days in Claude Code during a database migration and asks his admin when he will hit a cap. A friend at another company, also on Claude Enterprise, has warned him about limits.

The answer depends on the kind of Enterprise plan. The developer's company has the single Enterprise seat, which is usage-based. Usage-based Claude Enterprise plans set no usage limits at the plan or seat level and include no token allowance. The organization pays for actual consumption at standard API rates instead of being capped at a fixed amount. His admin can still set spend limits for the organization or for him individually, so he should ask about those.

His friend's company is on a seat-based Enterprise plan with Standard and Premium seats, where usage limits do apply.